**We reach Claude through cloud providers, Bedrock included. Do progress updates work there, and how do I pass the beta?**

Progress updates, Claude's short notes between tool calls, are in beta on all of these platforms:

* Claude API
* Amazon Bedrock
* Amazon Bedrock (bedrock-runtime)
* Claude Platform on AWS
* Claude Models on Google Cloud, both Anthropic managed and Google managed
* Microsoft Foundry

Each request needs the `thinking-display-updates-2026-08-18` beta, `thinking.display` set to `"updates"`, and a supported model such as Claude Opus 5.5. On Amazon Bedrock (bedrock-runtime), put the beta in the `anthropic_beta` array of the request body:

```json
"anthropic_beta": ["thinking-display-updates-2026-08-18"]
```